**`$.store` in the Claude Code mods API**

`$.store` is a namespace of the mods API, the object that Claude Code passes as `$` to each of a mod's hooks. It provides a key-value store whose values are JSON. The store is the plugin's own, meaning it belongs to the plugin that the mod is part of. Claude Code keeps it between local sessions on the same machine.